A platform team that provisions Claude workspaces with scripts can avoid editing limits by hand in the Claude Console. The scripts can set and clear each workspace's limits, and a later check can confirm that the stored overrides equal what the automation expects. The same team can see how close it has run to its limits by placing past usage from the Usage and Cost Analytics API beside the configured values. The limits side of all this work is the Rate Limits API, part of the Admin API.